"One word, one unit" is the rule coded into a subtitle-translation tool that estimates how much text it sends to Claude. The rule splits on spaces, and it gives odd estimates for Japanese dialogue and for lines full of symbols.

A language model works in tokens, its smallest individual units, and a token is not always a word. It can correspond to a whole word, a subword, a single character, or even a byte in the case of Unicode. For Claude, how many characters one token stands for depends on both the model and the language, so no fixed ratio covers English and Japanese subtitles, or every Claude model.

Instead of splitting on spaces, the tool can use token counting, Claude Platform's way to get exact counts, with the model that will do the translating.